The Workload identity page of the Claude Console, at `platform.claude.com/keys/workload-identity`, is where SPIFFE federation with the Claude API is set up interactively. Clicking **Connect workload** and choosing **Custom OIDC** starts a wizard that registers a federation issuer, creates a service account and creates a federation rule. These three resources are what Workload Identity Federation needs on Anthropic's side for a SPIFFE workload, such as one identified by SPIRE. The same values can be sent to the Admin API in place of the wizard.